**Questions and answers: Tidio's CTO on using Claude**

These answers summarize what Marcin Gwizdała, CTO of the e-commerce customer service platform Tidio, said in Anthropic's customer story about Lyro, Tidio's Claude-powered agent. The story does not identify specific Claude model versions.

*What do customers bring to each support channel?*
They choose live chat when they feel the issue is easy, such as a login problem, a system bug or a failed discount code. E-commerce email is mostly about issues requiring action, such as returns, and these often need to trigger specific business processes. Gwizdała described emails as multi-paragraph explanations of more complicated problems that need more nuanced understanding.

*Why does Tidio trust Lyro in front of customers?*
Safety and reliability were Tidio's main concerns when it selected an AI partner. Gwizdała said Claude followed instructions and prompts better than alternatives the company tested. Claude's built-in guardrails, together with Tidio's additional security layers, made Tidio confident that Lyro would not give customers harmful or inappropriate responses.

*Is only one Claude instance involved?*
No. Tidio developed a system of agents, different Claude instances cooperating behind the scenes. One rates the conversation and another summarizes it.

*Does Tidio use Claude to recommend products?*
Yes. Its Product Recommendation Engine has Claude interpret vague requests, search thousands of products and suggest personalized matches. Gwizdała's example was a visitor to an RC toy site seeking something for an eight-year-old niece; he said Claude can search, verify age-appropriateness and recommend matches in six to nine seconds. Belasante, a Tidio customer, generated over $60,000 in additional revenue with the engine.